Since a robotics lab limited which network addresses may call the Claude API, three symptoms have appeared. Some sessions sit paused, others never leave the queue, and the emergency stop script has no effect.

Each symptom points to an address missing from the organization's IP allowlist (beta), which makes covered Claude Managed Agents (beta) endpoints reject unlisted senders:

- **Paused sessions:** Add the servers that send tool results or approvals. Sessions waiting on them otherwise stay paused.
- **Queued or stalled sessions:** Add the self-hosted sandbox workers and also the sandboxes those workers launch. Without them, sessions can stay queued or stop making progress.
- **A stop that fails:** Add the people and scripts that stop an agent. If they are left out, they cannot interrupt a session, and it keeps running.

For Managed Agents, IP allowlisting works only on the first-party Claude API.